**After resetting a plugin's org-wide install setting, how do I confirm it went through? The plugin's timestamp didn't move.**

The timestamp is not supposed to move. Removing an installation setting through the Claude Enterprise Plugins API leaves the plugin's `updated_at` as it was. You have two other signals. The first is the response body, which for the organization target looks like this:

```json
{
  "type": "plugin_installation_setting_deleted",
  "plugin_id": "plugin_01Hq3vX8kZcN2mB7pR4tY9wL",
  "target": { "type": "organization" }
}
```

It has no `id`; the pair of `plugin_id` and `target` identifies what was removed. When a group's setting is removed, `target` has the type `rbac_group` and carries the `rbac_group_id`. The second signal is the Compliance API Activity Feed, where the removal is recorded.